Media is the subject of exactly two tool names in a list of 24 on a Claude marketplace page for fleet data. One is `GetMediaUrl`, whose name refers to a media URL, and the other is `DownloadMediaFile`, whose name refers to downloading a media file. The plugin that lists them is MyGeotab MCP, which connects a fleet in MyGeotab to Claude.